Buying a Marketplace subscription, turning on services and opening the Claude Console each call for a different permission when you set up Claude Models on Google Cloud (Anthropic managed). The purchase depends on Google Cloud Marketplace purchasing permission on the billing account, and turning on services depends on a permission held on the project. Opening the Claude Console depends on an IAM role. The predefined roles `roles/claude.viewer` and `roles/claude.user` don't allow it, so among the predefined roles the person needs `roles/claude.admin`.